**What to leave untouched in an async conversation with thinking**

Several parts of a Claude Messages API conversation are risky to change when async tools are in use. One is the wait tool, which lets Claude wait on running calls: introducing or modifying its entry is a risk. Another is any result followed by a response that contains a thinking block. A third appears once there is a compaction summary, namely a call unfinished at that moment and its most recent result before the summary, neither of which should be removed or altered. Such changes, among others, can fail the prefix check of preserved thinking.